**Q: On the Seats page in our Claude for government tenant admin portal, one billing account has no number fields at all. It just says "Managed by" and an organization's name. Is something broken?**

Nothing is broken. When a billing account displays **Managed by** followed by an organization's name where the number fields would normally be, the seats on that account are managed by the Primary Owners of the named organization. Normally a tenant administrator changes allocations by editing those fields and clicking **Save**, but for this account the fields aren't there to edit. Take any allocation change for that billing account to the Primary Owners of the organization shown in the label.